A graphic designer on deadline cares little about how fast pictures get labeled. His question is whether automatic descriptions help people like him locate the right photo sooner.

One reported answer comes from Wedia Group, which provides digital asset management (DAM) software for organizing and searching visual content. After Wedia integrated Claude into its DAM platform to generate image metadata such as captions and scene descriptions, its clients reported a 70% improvement in their ability to quickly find relevant images.

The 70% figure comes from the clients' own reports, as relayed in Anthropic's Wedia Group case study. It concerns finding images, and it is separate from the case study's other percentage, a 90% reduction in the time taken to generate metadata.